While building a meeting scheduler, a developer sets one option for all calendar actions and a different option for a single action. She wonders whether the single entry wipes out the shared option and whether she must repeat it.

She does not need to. In the MCP connector, the beta Messages API feature for remote Model Context Protocol servers, `mcp_toolset` values merge field by field. A tool's entry in `configs` ranks highest, `default_config` comes next, and system defaults fill whatever remains.

```json
{
  "type": "mcp_toolset",
  "mcp_server_name": "google-calendar-mcp",
  "default_config": {"defer_loading": true},
  "configs": {"search_events": {"enabled": false}}
}
```

`search_events` ends up with `enabled: false` from `configs` and still takes `defer_loading: true` from `default_config`. Every other tool gets `enabled: true` from the system default along with `defer_loading: true`, which means its description is not sent to the model initially.